A release engineer sees that an automated review cost more than she expected and that one step reached its limit early. She wants to know what else might be counting against the limits.

In the pull request review crew from anthropics/claude-quickstarts, one possible cause is the permission check. The crew runs in auto mode, in which commands are checked either on the server or by Claude Code's own classifier. Where Claude Code uses its own classifier, those requests are billed. They count toward the cost shown in the crew's comment and toward the caps, so a step can reach its limit sooner.

The authors' measurements give a sense of scale. The classifier added about $0.74 a pull request where Claude Code ran it, and $0.40 on top of $0.68 in their demo run. Where the server does the check, it's free.